Leila works half her week in customer support and half in market research, so she belongs to both groups in her company's Claude organization. The support team's permissions leave out web search, and the research team's include it. Her administrator wonders which one counts.

On a Claude Enterprise plan, a member whose role is "Custom" gets access from the custom roles assigned to their groups. When a feature is enabled at the organization level, the member has it if any one of those custom roles grants it. Leila therefore has web search through the research role, even though the support role doesn't grant it.

One more level remains: a feature granted by a role is available unless the member has disabled it in their own settings. If Leila reports that web search is missing, her personal settings are worth checking.